The dropdown in a law-office management tool offers four choices when a new partner is added to the firm's Claude Enterprise organization: user, managed, membership admin, and owner. Only half of that list can be backed by the Admin API.

For Claude Enterprise organizations, the Admin API assigns exactly two roles, `user` and `managed`. That holds both when an invite is created and when an existing member's role is updated, and both calls need a key with the `write:members` scope. Owner and membership admin cannot be assigned this way. Administrative roles are given out in claude.ai organization settings.

The limit also covers people who already hold an administrative role: the API can neither modify nor remove them. The developer should cut the dropdown to `user` and `managed`, and send requests that involve administrators to claude.ai organization settings.